**Q: What do I send to run a single SQL query through the Redshift Data API, and what comes back?**

Use the `ExecuteStatement` action. As documented in the redshift-api skill of Anthropic's claude-tag-plugins repository, it takes the connection fields (target, auth and `Database`), a `Sql` string, optional `Parameters`, and a `StatementName` of at most 500 characters. Parameters are name/value pairs that the SQL references as `:name`:

```json
{
  "ClusterIdentifier": "my-cluster", "Database": "dev", "DbUser": "me",
  "Sql": "SELECT * FROM t WHERE id = :id",
  "Parameters": [{"name": "id", "value": "42"}],
  "StatementName": "lookup-t"
}
```

The response includes an `Id` for the statement. It also returns the target you connected with: `ClusterIdentifier` for a provisioned cluster or `WorkgroupName` for Serverless, and only that one of the two.